# One name, two meanings: `ANTHROPIC_API_KEY` around a self-hosted server

On the Docker Compose development stack for self-hosted Claude Managed Agents, the same variable name appears in two places with different values, and each program needs its own environment.

| Program | Needs | Should not get |
|---|---|---|
| The server | `ANTHROPIC_API_KEY` from `.env`: a Claude API key created in the Claude Console, used for model calls | The shell's Anthropic variables |
| The `ant` CLI | `ANTHROPIC_BASE_URL` plus `ANTHROPIC_API_KEY` set to the server API key | An empty environment, which sends it to the hosted service |

In the `.env` file, the Claude API key replaces the `sk-ant-...` placeholder. The server API key is stored separately as `CMA_SERVER__API_KEY`, produced by `openssl rand -hex 32`, and is what applications present to the self-hosted server.

A shell prepared for `ant` is therefore the wrong environment for Compose. Putting `env -u ANTHROPIC_BASE_URL -u ANTHROPIC_API_KEY -u ANTHROPIC_AUTH_TOKEN` before each `docker compose` command stops those values from reaching the server. The reverse mistake happens in shells that don't carry variables from one command to the next: each `ant` command there needs both variables set again.

A third variable joins once you set up the console on your server. From that point Compose runs with `COMPOSE_FILE` naming two files, and a shell without persistent variables needs the assignment on every Compose command. Both prefixes together look like this:

```bash
COMPOSE_FILE=docker-compose.yml:docker-compose.oidc.yml \
  env -u ANTHROPIC_BASE_URL -u ANTHROPIC_API_KEY -u ANTHROPIC_AUTH_TOKEN \
  docker compose logs -f cma-server
```